Tomás, a junior admin at a film production company, sees that a setting in his configuration has been deprecated. His instinct is to delete the line today and adjust the other values later. He asks a colleague whether the sequence makes any difference.

It does. For Claude Desktop on third-party clouds, Anthropic gives a fixed order for moving off Suspend session deletion (`sessionRetentionHold`) while keeping the idle sessions it kept. Step one is setting `chatSessionRetentionDays`, `coworkSessionRetentionDays` and `codeSessionRetentionDays` to 3,650 days, in the configuration that sets them and in each per-group policy that sets any of them. Step two is removing `sessionRetentionHold`, and it happens only once devices have the new periods. Tomás should therefore leave the line alone until the 3,650-day values have reached devices, and act before 12 pm PT on December 17, 2026.